A dog-walking marketplace wants its scheduling assistant to sound warmer. The developer hesitates over the request body, wondering whether sending only the new instructions will wipe the model choice and the attached tools.

It won't. An agent update in Claude Managed Agents (`POST /v1/agents/{id}`) preserves every field the request leaves out. This body changes the system prompt and nothing else:

```json
{"system": "You schedule dog walks in a warm, friendly tone."}
```

Fields that are sent get replaced. The scalar fields `model`, `system`, `name` and `description` take the new value, so the text above becomes the entire system prompt. The array fields `tools`, `mcp_servers` and `skills` are replaced wholesale, so a supplied array becomes the full list. Since the body above omits all three arrays, the agent keeps the tools, MCP servers and skills it had.